**My tool schemas keep drifting away from the Python functions they describe, because I edit one and forget the other. Does the Claude SDK have a fix?**

It does when you use the tool runner, the beta SDK feature that executes Claude's tool loop. The Python helper `beta_tool` takes a plain function and makes it runnable by that runner. Applied as the decorator `@beta_tool`, it derives the tool's input schema from the function signature, which keeps the schema beside the implementation and spares you a separate dict.

```python
import json
from anthropic import beta_tool

@beta_tool
def list_calendar_events(date: str) -> str:
    """List all calendar events on a given date.

    Args:
        date: Date in YYYY-MM-DD format.
    """
    return json.dumps({"events": []})
```

The import comes straight from the `anthropic` package, and the decorated function goes into the `tools` list of `client.beta.messages.tool_runner()`.